**Returning agent-toolset results from a self-hosted environment**

When a Managed Agents session (Claude API, beta) uses a `self_hosted` environment, the server does not execute sandbox-routed tools; the client does. After running such an agent-toolset tool, the client reports the outcome to the session by sending an event. That event is the user tool result event, `BetaManagedAgentsUserToolResultEvent`, and it is not valid on any environment other than `self_hosted`. Results of custom tools use a different event, `BetaManagedAgentsUserCustomToolResultEvent`.